Customers may open new tabs in the middle of a co-browsing session, and the Zoom Cobrowse SDK can let the session continue when they do. The configuration enables the behavior and supplies a cookie key (base64 encoded) through `stateCookieKey`. In the zoom-cobrowse-sdk skill of the partner-built Zoom plugin (anthropics/knowledge-work-plugins), this feature is multi-tab session persistence, set through `multiTabSessionPersistence`.

```javascript
multiTabSessionPersistence: {
  enable: true,
  stateCookieKey: '$$ZCB_SESSION$$'
}
```